To learn which plugins in an uploaded marketplace `.zip` would be left out of a claude.ai synchronization, and why, look for objects shaped like this one from the example report of Validate Plugin Marketplace Archive:

```json
{
  "error": "error",
  "error_code": "marketplace_sync_plugin_missing_manifest",
  "name": "name"
}
```

Such an object carries `name`, `error` and `error_code`, the last shown with the example value `marketplace_sync_plugin_missing_manifest`. The array that collects them is `plugin_errors`. This Plugins API endpoint requires a Claude Enterprise organization without HIPAA readiness enabled and is not offered to Claude Platform (Claude Console) organizations.